**How long does a Messages API message thread survive?**

*Using message threads. A user might return after lunch. Will the thread still be there?*

Don't count on it. Message threads are the beta feature of the Claude Messages API in which the API keeps a conversation so that later requests send only new messages. Two time limits matter. Plan for a thread to expire 5 minutes after the last response that the API stored. Separately, the API deletes every thread no more than 1 hour after its last use. Design around the 5-minute figure, because the hour is an upper bound on deletion and promises no availability. Threads are best-effort, so your application should keep the whole conversation for the user who comes back later.